Code review on a veterinary clinic's intake bot turned up a third branch: "the response was paused and also wants our appointment lookup run." Nobody could write a test that reached it.

The branch is unreachable, because the Claude API never returns that combination. A response with `stop_reason: "pause_turn"` means the API paused its server-side loop for tools that Anthropic runs, such as web search. It can end with a `server_tool_use` block that hasn't run yet, but it leaves no client `tool_use` block for the clinic's code to answer. When Claude stops so that the appointment lookup can run, `stop_reason` is `"tool_use"`, even if an unrun server call sits in the same response.

Two branches cover both states. Re-send a paused turn's assistant content as-is, and answer a `tool_use` turn with a new user message of `tool_result` blocks.